**Q: Quick check: Anthropic's workflow playback sample for computer use goes through the beta client and runs Sonnet 4.6 at 1280 by 720?**

Correct. The workflow playback example in Anthropic's May 13, 2026 article "Best practices for computer and browser use with Claude" calls `client.beta.messages.create` with `model="claude-sonnet-4-6"`, `max_tokens=4096` and `betas=["computer-use-2025-11-24"]`. It declares one tool, of type `"computer_20251124"` and named `"computer"`, with `display_width_px` 1280 and `display_height_px` 720. The `content` variable holds the user's prompt, the context block explaining the demonstration, and the labeled step screenshots.

```python
import anthropic

client = anthropic.Anthropic()

response = client.beta.messages.create(
    model="claude-sonnet-4-6",
    max_tokens=4096,
    betas=["computer-use-2025-11-24"],
    messages=[{"role": "user", "content": content}],
    tools=[{
        "type": "computer_20251124",
        "name": "computer",
        "display_width_px": 1280,
        "display_height_px": 720,
    }],
)
```